**Our agent gains and loses tools during a chat, and we slip in temporary reminders. What are the proper API names for this?** *Today we rewrite `tools` and strip each reminder afterwards. We run Claude Sonnet 5.5.*

The Claude API feature is mid-conversation system messages and tool changes. It uses messages with `role: "system"`, the `clear_at` field, and `tool_addition` / `tool_removal` for changing tools.

Your current approach is costly on Claude Sonnet 5.5, which has preserved thinking. Each `thinking` block's `signature` records the top-level `system` prompt, the set of `tools` and every earlier message. A tool list that grows, or a reminder injected and then stripped, changes what was already sent, so the reasoning after the edit is lost (`drop_block`) or the request fails (`error`).